**Q: We store a bookmark of the last event we processed. On reconnect, can we continue from there to find unanswered tool calls?**

Don't resume from the bookmark for this job. In a Claude Managed Agents session with async tools (beta, header `managed-agents-2026-04-01`), an event can become readable later than an event that follows it. If event A comes before event B but became readable after you read B, then resuming from B skips A, and A might be a call that waits on you.

To find the pending calls, first list the session's threads. Then list the events of each thread from the start. That full read is the input from which you collect calls and filter out the ones that no longer need an answer.